The system prompt behind a hotel chain's booking assistant has grown for two years. Several people added rules, some rules appear twice, and one line says to keep replies brief while another asks for thorough detail. The developer wonders whether all that text slows the Claude API calls and plans to cut lines by instinct.

When the prompt text itself is the thing to change for a shorter wait, the `prompt-audit` subcommand of the `/claude-api` skill is the tool. Its pattern tables and its keep list are the reference for finding instructions that are dated, repeated or contradict each other.

Asking `/claude-api latency-optimize` whether the prompt can be shorter or cleaner brings it in. The answer first covers what the prompt holds, what could go and which part of the wait a shorter prompt moves. It then runs `prompt-audit` and briefly reports each finding's location, its pattern and the suggested edit.